**How to store and refresh tokens for a Zoom Team Chat API app**

The Zoom plugin is a partner-built Claude plugin for planning, building and debugging Zoom integrations, kept in Anthropic's `knowledge-work-plugins` GitHub repository. Its Team Chat skill includes an example file, `token-management.md`, on handling user tokens for the Team Chat API. These steps follow that example.

**Step 1: Keep three values for each user.** The plugin's example says to store the following per user:

- `access_token`, the token that the app uses for API calls
- `refresh_token`, the token that the app uses to get a new access token
- `expires_at`, the expiry time, saved as an absolute timestamp

An absolute timestamp names a fixed point in time, so the app can compare it directly with the current time.

**Step 2: Pick one of two ways to refresh.** The example offers them as alternatives. The first is to refresh "just-in-time", when an API call fails with token expiry. The second is to refresh proactively, once this condition is true:

```
now >= expires_at - 60s
```

If a user's `expires_at` is 14:00:00, the condition becomes true at 13:59:00, which is 60 seconds before the stored expiry.

**Step 3: Expect the refresh token itself to stop working.** The example lists this as a pitfall: refresh tokens can expire, and they can be revoked. It names two cases, a user removing the app and an admin blocking the app. A stored `refresh_token` is therefore not guaranteed to stay usable, whichever strategy from step 2 the app follows.